Two co-authors of a trial plan disagree over small matters: whether ages should be shown as averages or midpoints, and how strong a result must be before they call it real. A medical writer suggests they fix these choices in writing, using Section 9.4.1, General Approach, of `FDA-Clinical-Protocol-Template.md` from the clinical-trial-protocol skill in Anthropic's anthropics/healthcare repository.

The items there are a guide, to be addressed as appropriate. For descriptive statistics, the template suggests describing how categorical and continuous data will be presented, with percentages, means with standard deviations, median and range as examples. For inferential tests, it suggests indicating the p-value and confidence intervals for statistical significance (Type I error), and whether the tests are one- or two-tailed. The authors record their decisions on both points in place of the `<Insert text>` marker and delete the italic instructions.